**Q: I ran `claude plugin enable`, got a success line, and right below it a warning that my settings file "does not load". So did it work or not?**

The command itself worked, but what it wrote to that file is being ignored. The warning `does not load (...), so Claude Code ignores the whole file` means the settings file it names contains an error. Until that's fixed, Claude Code ignores the entire file, including anything the command just wrote there.

It can follow the success line of `claude plugin install`, `claude plugin enable`, `claude plugin disable`, or `claude plugin marketplace add` in your shell, and begins like this:

```text
⚠ /home/user/.claude/settings.json does not load (its "permissions" is not valid), so Claude Code ignores the whole file, including anything this command wrote there.
```

The parentheses name the error to fix.